**How to switch an Amazon Bedrock account to the `none` retention mode on `bedrock-runtime`**

Companies that offer zero data retention (ZDR) on Claude models to their end customers through Amazon Bedrock set the AWS account's data retention mode to `none`. In that mode, Bedrock blocks any model that would store requests or responses. Do this in each AWS region that you use, and only in accounts that have ZDR. If the account serves Claude Fable, leave the mode alone and contact your Anthropic account team, because `none` can block Claude Fable. An account set up for Enterprise Frontier Safeguards also needs a conversation with that team first.

After you have checked that your models allow the mode, follow these steps:

1. Record the current mode so that you can restore it. On the `bedrock-runtime` endpoint, this AWS CLI command shows it:

   ```bash
   aws bedrock get-account-data-retention --region us-east-1
   ```

2. Change the mode for `bedrock-runtime`:

   ```bash
   aws bedrock put-account-data-retention --mode none --region us-east-1
   ```

3. Handle `bedrock-mantle` separately. The two endpoints each keep their own retention setting, so the command above doesn't change `bedrock-mantle`.

4. Send a test request to every model that the earlier check of `allowed_modes` couldn't find. An answer from Amazon Bedrock means that the account can use that model with ZDR. A `ValidationException` about the retention mode calls for a rollback: set the mode that you recorded in step 1 again, and contact your Anthropic account team.

The value from step 1 is what makes the rollback in step 4 possible, so write it down before you change anything.